Four verdicts are available for each difference between a rulebook-driven port and a native port: rulebook right, native right, both defensible, or both wrong. Every verdict needs evidence and sits in a row beside the lines quoted from each version and the rule section at fault, or the gap where the rulebook was silent. Formatting differences are removed beforehand by the target formatter. The agent producing these rows is the diff inspector, specified in `prompts/03-stress-test.md` of Anthropic's Claude Code Migration Kit.